**Q: Experienced Terraform user, new to this provider. I assume editing only `betas` on `anthropic_beta_spend_limit` won't recreate the limit. True? And what if a beta value goes stale?**

True: when the `betas` list is the only thing that changes, the resource updates in place. The argument is an optional List of String whose values are sent in the `anthropic-beta` header, added on top of whatever `betas` the Anthropic provider itself is configured with. If the API stops accepting one of the values, correct the list in your configuration and then apply without refreshing:

```shell
terraform apply -refresh=false
```